A platform engineer at a language-tutoring startup keeps a spreadsheet of which backend job may call which Claude endpoint. She has been making up her own labels and guessing which calls change data.

Claude Models on Google Cloud (Anthropic managed) already names all of this through Google Cloud IAM. There are 74 documented permissions covering 118 routes, so a single permission can authorize several routes. The short form of each name is `resource.verb`: in `messages.create`, the resource is `messages` and the verb is `create`.

The verb settles her read-or-write column. Permissions ending in `get` or `list`, such as `files.get` and `models.list`, are the read-only ones.

Her spreadsheet needs one more column for availability. Some of the 118 routes might not be available to her organization, so she checks feature support before planning a job around a route.